**I fetched a Claude Tag Bundle by its ID and can't see which repos or Plugins it has. Am I doing something wrong?**

No, that is how the endpoint works. Get Bundle (`GET /v1/organizations/claude_tag/bundles/{bundle_id}`) in Anthropic's beta organization API returns one Bundle but not what that Bundle grants. Four other endpoints supply those details:

- Get Bundle Plugins returns its Plugins.
- Get Bundle Repositories returns its repositories.
- List Bundle Credentials returns its credentials, without any secret.
- List Bundle Domains returns its domains.

Each is a GET on the Bundle's path followed by `/plugins`, `/repositories`, `/credentials` or `/domains`.